**What should my gateway send back when a Claude Tag token fails validation? I was planning to include the token and the failed check in the response so debugging is easier.**

Skip that detail and return a generic 401 that doesn't echo the token. A service verifying the identity token from Claude Tag's Federated agent access has five checks to run: signature, issuer, audience, expiry, and subject. One failure among them is enough to reject the token, so a token with a good signature but another organization's subject gets the same plain 401 as an expired one. For debugging, record the subject and your decision in your logs, and keep the token itself out of them.